Agent code stays off Anthropic's side in the openshell-policy reference of `anthropics/claude-quickstarts`, which runs the tools of each Claude Managed Agents session in an NVIDIA OpenShell sandbox. Anthropic's API keeps only the agents, the sessions and the agent loop. Something on the sandbox host therefore has to pick up the work: a poller claims sessions from the worker environment, authenticating with the environment key. The script that launches it is `start.sh`, which runs the poller of `../openshell` and names the dispatcher hook through `ON_WORK_HOOK=dispatcher/hook.sh`.